Guests at a ski resort chat with an assistant about rentals, lessons and which lifts are open. To keep replies cheap, the developer runs Claude Fable 5.1 at `low` effort and gives it a lookup tool for current conditions. Questions about today's lifts sometimes get answered with no lookup at all, so he is about to turn effort up for every chat.

The symptom is a known difference: at `low` effort, Claude Fable 5.1 is less likely than Claude Fable 5 to call a search or retrieval tool and more likely to answer from memory.

Raising effort everywhere may be more than he needs. Effort can be changed mid-conversation, and in some cases the simplest fix is to raise it only for the affected turns. Here that means the turns about live conditions, while the rest of the chat stays at `low`. In other cases, a system prompt nudge toward verification helps.